`not granted` is the label that `claude plugin eval` prints in its progress output beside a tool that an eval case asked for but that you didn't grant with `--allow-tools`. Eval runs of a Claude Code plugin never stop to ask for permission. When a built-in tool needs a grant you didn't give, Claude Code removes that tool from the session. The command is available in Claude Code v2.1.269 or later.